Which beta value goes with Admin API calls that connect your own Google Cloud Storage bucket to Claude Platform? Those calls are part of Enterprise Frontier Safeguards, a beta abbreviated EFS, and the value starts with that abbreviation: `efs-2026-10-01`. It travels in the `anthropic-beta` header. Take care not to mix up its date with the one in the version header, because cURL requests for customer-owned storage also send `anthropic-version: 2026-10-21`. The full beta header reads `anthropic-beta: efs-2026-10-01`.